**I figure a prompt for a Claude Code cloud session only needs to list the edits I want. Is there any reason to mention things I don't want changed?**

There is. For a cloud session, where Claude Code works on your GitHub repository on cloud infrastructure without your active supervision, define both sides in the prompt: what should change and what should stay the same. This refactoring prompt covers both:

```
Split the UserService class in /src/services/user.go into three focused services:
  - UserAuthService (login/logout/sessions)
  - UserProfileService (profile CRUD operations)
  - UserPreferencesService (settings/preferences)

Ensure all tests still pass.
```

The three new services describe the change. The last line describes what has to hold steady, which is the behavior that the existing tests cover.